**Q: Writing the upgrade ticket for Claude Fable 5.1 → 5.2. What goes under "risks"?**

Four changes in Claude Fable 5.2 can break code:

1. **Prefix check:** If anything before a thinking block has changed since the model produced it, the request gets a 400 error.
2. **Thinking blocks:** Most models can't read Claude Fable 5.2's thinking blocks. Switching back to Claude Fable 5.1 drops them with no error.
3. **Computer use:** The earlier `computer_20251124` tool returns an error on every platform except Amazon Bedrock. The `computer_toolset_20260801` toolset is the supported route.
4. **Advisor tool (beta):** A Claude Fable 5.2 executor, the model that consults the advisor, needs Claude Fable 5.2 or Claude Mythos 5.2 as its advisor.

Item 2 deserves extra attention in testing because the request still succeeds.